**I'm deep into a huge conversation in Claude Code and want to switch to a model with a smaller context window. What happens if it doesn't fit?**

It gets summarized before the new model takes over. The context window is the amount of conversation a model can take in at once, so a long session may exceed a smaller one. Claude Code 2.1.301 (October 15, 2026) improved this switch: a conversation too long for the new model is summarized first, and the previous model, the one you are leaving, writes that summary.

The step applies when the conversation is too long for the model you are switching to.